Tomás manages devices through MDM. Engineering keeps its Claude plugins on GitHub and wants them on every machine, while the finance team serves optional plugins from an internal web server. He wonders whether one configuration can cover both.

In Claude Desktop on 3P, the `allowedPluginMarketplaces` setting, delivered by MDM or a bootstrap server, is an array with one entry per plugin marketplace (a `marketplace.json` catalog of plugins):

```json
[
  {
    "source": "github",
    "repo": "acme-corp/claude-plugins",
    "ref": "a1b2c3d4e5f6a7b8c9d0e1f2a3b4c5d6e7f8a9b0",
    "credentialKind": "userGit",
    "installationPreference": "auto_install"
  },
  {
    "source": "url",
    "url": "https://plugins.acme.example.com/claude/marketplace.json",
    "credentialKind": "inferenceCredential",
    "installationPreference": "available"
  }
]
```

The first entry points at a GitHub repository, is pinned to a full commit SHA, and installs its plugins automatically. The second points at a catalog hosted over HTTPS and lets users install what they want. In a macOS profile or the Windows registry, Tomás must encode the array as a string.